**When message threads are worth using**

Message threads, the Claude API beta that keeps earlier turns on the server, suit any long or heavy multi-turn conversation, according to the Claude Cookbook's latency guidance. Their benefit comes from the payload a client no longer uploads, so it depends on how much payload exists. An agent whose typical task is a few calls of plain text has little for a thread to remove; the Cookbook's own insurance desk agent was such a case.